Priya directs engineering at a logistics company where six teams were given Claude Code last spring. Her only picture of adoption comes from hallway conversations and a survey that half the developers ignored. She wants real numbers on who picked the tool up and what it produces.

Claude Code usage analytics is built for this question. It lets owners of Team and Enterprise plans, as well as Claude Console users, monitor how their organization uses Claude Code. The feature tracks productivity metrics and adoption patterns across teams, so Priya can look at recorded activity and retire the survey. Her company is on a Team plan and she holds an Owner account, so she opens Analytics > Claude Code at claude.ai/analytics/claude-code. Individual Pro, Max and Ultra plans don't include these analytics at this time.